**`/branch` and `--fork-session` in Claude Code**

`/branch` and `--fork-session` both fork a Claude Code session, which means branching off from an existing one. `/branch` is run from inside the session to be forked. `--fork-session` is used from the CLI together with `--resume` and the ID of the session:

```
claude --resume <session-id> --fork-session
```

Replace `<session-id>` with the ID of the existing session.